**We don't have a revision field in our ERP; the rev letter is tacked onto the part number. Can Claude for Manufacturing cope with that?**

Yes, that is one of three options its onboarding records for where the part revision lives. The revision can be in a named field such as `custitem_revision`, in the item-ID suffix with its pattern written down (in `PN-10047-A`, the letter after the last hyphen), or not in the ERP at all, living only on the drawing. Two skills read this setting: `supplier-quote-request`, for its revision hard stop, and `quote-build`. The suffix pattern has to be recorded during onboarding, because Claude for Manufacturing's skills are told never to infer it on their own.